**We send lots of payments for nearly the same dollar amount. When the TRES skill lists transactions that might have paid a bill, how am I supposed to tell them apart?**

The tres-invoice-bill-matching skill (TRES Finance plugin for Claude Code) anticipates this. It tells Claude to show up to 5 candidate transactions in a numbered list, each with the truncated tx hash (like `0xabcd…1234`), sender → recipient addresses in the same shortened form, token amount and symbol, fiat value, and timestamp. The addresses and token amounts are there to disambiguate transactions that cluster near the same fiat amount. If no good matches exist, Claude is told to say so and ask you for a tx hash rather than dumping a big list.